**Q: Claude wrote a mod for me in Claude Code and I got asked twice about turning it on. Why two prompts?**

That is expected when your organization has turned on `forceHotReloadPrompt`, an option of the built-in `sec-default` plugin. The plugin reads no mode, so in default, acceptEdits and plan mode you get the engine's question about the session's dev-mods folder and then the plugin's, which names the organization. In bypass, and in auto while its classifier runs, the plugin's question is the only one.

`Turn them on` loads the folder's mods in that session. `Not now` refuses them with `you answered Not now (forceHotReloadPrompt); <plugin> was not loaded`. Either answer stands for the process, so a reload on each edit does not ask again.